SEP-1686, titled Tasks, is a Standards Track proposal for the Model Context Protocol (MCP). It was created on 2025-10-20 and has reached Final status. The document is kept as a historical record of the experimental tasks feature that shipped in the `2025-11-25` MCP specification, so protocol changes made after finalization do not appear in it. The draft MCP specification takes tasks out of the core protocol and places them in the `io.modelcontextprotocol/tasks` extension, which is SEP-2663. Authoritative requirements come from the current specification and its changelog.